**Q: Hi! I just want to send one line of text to Claude from my PHP script. Can I hand `messages` a plain string, or does it want some structure?**

It wants structure. In the Anthropic SDK for PHP, the `messages` argument of `$client->messages->create()` is an array of associative arrays, and each inner array has a `role` key and a `content` key. Even a single message is wrapped in an outer array, which is why you see double brackets:

```php
$message = $client->messages->create(
  maxTokens: 1024,
  messages: [['role' => 'user', 'content' => 'Hello, Claude']],
  model: Model::CLAUDE_OPUS_5_6,
);
```

The `role` value `'user'` marks the text as coming from the user, and `content` holds the text. In this snippet `$client` is an `Anthropic\Client` and `Model` is `Anthropic\Messages\Model`.